After a first round of training on your own data, Claude may still produce some legal summaries that miss the mark. Those weak outputs are useful: add them as new examples and refine the model again. Repeating the cycle forms a feedback loop that, with time, yields a highly specialized summarization model. Because fine-tuning (available for Claude only on Amazon Bedrock at present) is not a one-time process, its final step is to improve iteratively.